Commands used with the Claude bash tool often combine several steps in one line, joined by `&&` or a pipe. The application runs the whole line in its bash session and returns the output to Claude. Four typical examples:

- Tests: `pytest && coverage report`
- Builds: `npm install && npm run build`
- Code search: `find . -name "*.py" | xargs grep "pattern"`
- Process inspection: `ps aux | grep python`